**Q: I keep hearing that Claude Fable 5.2 is on Bedrock, but I can't find an ID for it among the `bedrock-mantle` models. Am I missing something?**

You're looking at the wrong endpoint for that model. Amazon Bedrock has two: `bedrock-mantle`, which provides the Messages API at `/anthropic/v1/messages`, and `bedrock-runtime`, which provides the `InvokeModel` and `Converse` APIs. Their model lineups differ. Claude Fable 5.2 and Claude Mythos 5.2 are available through `bedrock-runtime` alone, whereas Claude Fable 5.1 and Claude Fable 5 are on `bedrock-mantle`.

Whenever a Claude model is absent from `bedrock-mantle`, check the `bedrock-runtime` model list next. AWS also publishes a page titled "Endpoint availability by models" that maps each model to its endpoint: `https://docs.aws.amazon.com/bedrock/latest/userguide/models-endpoint-availability.html`.